The October bill for an HVAC technician's troubleshooting app came in lower than the developer forecast. Traffic was flat, the model was still Claude Sonnet 5.5, and each question still reused the same cached service manual.

A price change accounts for it. On October 7, 2026, Anthropic lowered the price of prompt cache reads on Claude Sonnet 5.5 from $0.20 to $0.10 USD per million tokens, or from 0.1x to 0.05x the base input price. A cache read is input served from the prompt cache. Cache writes and all other prices were unchanged.

To fix the forecast, the developer halves only the cache read line: 50 million cached tokens read now cost $5 instead of $10. The price of a cache read differs by model, so this rate should not be copied to another model's row.